Out of habit, an engineer decommissioning a meeting-notes summarizer typed `terraform destroy` in the folder for the company's Anthropic-connected Amazon S3 bucket. The command failed, and he worries that half the resources are gone.

Nothing was removed. In the Terraform setup for customer-owned storage with Enterprise Frontier Safeguards (EFS, in beta on Claude Platform), four things carry `prevent_destroy`: the key, the bucket, the bucket's settings, and its bucket policy. Because of that, `terraform destroy` without `-target` fails and destroys nothing, so the IAM roles and Anthropic's access are still there too.

To remove Anthropic's access at the end of the shutdown, he runs the removal command in the Terraform file's header, using the region and values from setup. He types `yes` only if the plan lists nothing besides `aws_iam_role` and `aws_iam_role_policy` resources.